**What does `load_flag_conflict` mean?**

My MCP Inspector CLI load test exited with status 1 and `load_flag_conflict`. What did I do wrong?

That envelope `code` signals an invalid combination of options. The MCP Inspector CLI exits `1` with `load_flag_conflict` in these cases:

- `--load` is used with a method other than `tools/call`.
- `--load` is combined with `--app-info`, `--output-format`, `--list-stored-auth` or `--print-handoff`.
- The command contains a pair of `--load-*` flags that cannot be combined.

Check that the command has `--method tools/call`, remove any of those four incompatible flags, and then look for two `--load-*` flags that clash.